A finance analyst at a software company notices that spending on AI features rises gradually, and by the time a total looks wrong she can't say which task got more expensive. The finance team at Eve Legal, an AI-native platform for plaintiff law firms, watches cost at the level of the workflow. According to Anthropic's case study on the company, the team uses Claude-built dashboards that flag when the cost of a workflow creeps up week over week. The example given is writing a demand draft, one of the documents Eve produces for law firms. The dashboards are one case of Eve turning its tooling on itself, alongside Wall-E, the internal system in which Claude agent loops debug engineering issues.